# Decision guide: handling uncertainty in an FTO triage

The `fto-triage` skill (ip-legal plugin, Anthropic's claude-for-legal repository) produces a first-pass look at potentially blocking patents, not a freedom-to-operate (FTO) opinion. Its instructions tell Claude what to do at each uncertain point.

**Is the patent still in force?** Check the expiration date in USPTO PAIR, PatentCenter or the foreign equivalent, allowing for term adjustments, term extensions and terminal disclaimers. The skill treats a US patent as expired, and not a bar, if it failed a maintenance fee at 3.5, 7.5 or 11.5 years.

**Is a detail missing?** Do not make it up. The rule "Do not supplement silently" forbids invented patent numbers, unsupported claim elements and imagined expiration dates, and it requires crediting each patent to the search or to the user who raised it. Where fee status is unavailable, write "maintenance fee status not verified from search result — confirm in PAIR before relying on in-force status."

**Could a claim term be read narrowly or broadly?** If the choice changes the infringement read, flag the term and note both constructions without silently choosing. Claim construction is the attorney's job.

**Might indirect or divided infringement apply?** Note that induced, contributory or divided infringement may apply and requires patent counsel, and attempt no full analysis.

**What can the triage conclude?** It never concludes "no infringement." It picks one of three statements:

- "Product practices every element of Claim X as written; attorney review required before proceeding."
- "One or more elements are not clearly present; attorney review required to assess literal infringement and doctrine of equivalents."
- "Claim construction is dispositive on element [Y]; attorney construction required before proceeding."